# Case Study: Claude Desktop with Two MCP Servers

A user runs Claude Desktop with two Model Context Protocol (MCP) servers, the filesystem server and the official Sentry MCP server. The setup shows how MCP arranges connections and what kinds of features can travel over them.

**Connections.** MCP follows a client-server architecture. Claude Desktop is the host, meaning the AI application that manages the MCP clients, and it creates a separate client for each server. This setup therefore has two clients, each maintaining a dedicated connection to its own server.

**Locations.** Claude Desktop launches the filesystem server, which uses the STDIO transport and so runs on the user's machine. That makes it a "local" MCP server. The Sentry server is a "remote" MCP server, since it runs on the Sentry platform and uses the Streamable HTTP transport.

**Features.** MCP's data layer, the JSON-RPC 2.0 based protocol that defines the messages, groups what can happen between a client and a server into feature categories:

- *Server features* let a server offer tools for AI actions, resources for context data, and prompts for interaction templates.
- *Client features* enable a server to elicit input from the user.
- *Utility features* add notifications for real-time updates and progress tracking for long-running operations.

These categories describe what the protocol makes possible, and they are not a list of what the filesystem or Sentry server implements. One naming detail is worth noting: eliciting user input is classed as a client feature even though the server is the party asking for the input.